**If my coordinator has a tight domain allow-list, can I give a research subagent a broader one so it can reach more sites?**

That won't work, because in Claude Managed Agents (beta) multiagent sessions the web tool domain lists stack and can only narrow access. When a roster agent (one that the coordinator can spawn) calls `web_search` or `web_fetch`, three sets of rules bind the call: its own `allowed_domains` / `blocked_domains`, the lists of every agent that called it, and the coordinator's current lists. Allow-lists combine by intersection, so a domain must be permitted by each of them. Block-lists combine by union, so a domain blocked in any of them is blocked. A site allowed only on the subagent and missing from the coordinator's allow-list remains out of reach.